**Pairing the events of an added or removed credential**

One credential added to a Claude Tag Bundle, or deleted from it, leaves two Activity Feed events that share the credential's `id` under different field names. For an addition, match `credential_id` on `ccr_agent_proxy_credential_created` with `injected_credential_id` on `ccr_agent_proxy_rule_created`. For a deletion, start from `credential_id` on `ccr_agent_proxy_credential_deleted`. If the Claude Tag API performed that deletion, the accompanying `ccr_agent_proxy_rule_deleted` event has the matching value in `cascade_trigger_credential_id`.